**Before I commit to the `auto` permission policy for a Go worker that pulls jobs off a queue, what does my code have to be ready for?**

It has to be ready for pauses. Under the `auto` policy in Claude Managed Agents, which needs Go SDK 1.72.0 or later, a tool call can stop and wait for your approval. The event loop that reads the session's event stream is the code that answers such a call, so build that handling in from the start.

The right answer depends on who is present. If no person is watching the worker's run, reply `deny` to a paused call. Whatever the setup, never write a handler that replies `allow` to every paused call.